**Retired jobs still show as live on a dashboard**

Priya built an internal dashboard of her team's automated agent jobs. Jobs retired last month still show a green light, because her code reads only one field.

Her jobs are Claude Managed Agents deployments (beta, header `anthropic-beta: managed-agents-2026-04-01`). A deployment is a configured agent instance bound to an environment, credentials, initial events and an optional schedule. In the deployment object that `POST /v1/deployments` returns, `status` is computed and has two values: `"active"`, meaning the deployment can run sessions, and `"paused"`. No archived status exists. An archived deployment also reports `"active"`, and only a non-null `archived_at` timestamp marks it as archived.

Checking `archived_at` before `status` fixes the dashboard. In Python, with the response parsed into a dict:

```python
def label(deployment):
    if deployment["archived_at"] is not None:
        return "archived"
    return deployment["status"]  # "active" or "paused"
```